`MessageCreateParamsSystem?` is the type of the `System` property, which carries the system prompt in the Claude API C# SDK. It is a union with two cases: a `string` or a `List<TextBlockParam>`. The SDK defines no `SystemTextBlockParam` type, so each block of a system prompt is an ordinary `TextBlockParam`.

```csharp
System = new List<TextBlockParam> {
    new() { Text = longSystemPrompt },
},
```